An open-source maintainer works with several subagents in Claude Code, each with its own name, and keeps forgetting the exact spellings. She also stores shell one-liners in a notes file and retypes the leading exclamation mark by hand before pasting each one.

Two small changes in Claude Code 2.1.89, released April 1, 2026, save her the effort. Named subagents were added to the typeahead suggestions for `@` mentions, so typing `@` offers their names.

Pasting was also aligned with typing. When she pastes text in the form `!command` into an empty prompt, Claude Code enters bash mode, exactly as it does when she types `!`. For example:

```
!ls
```

The condition is that the prompt is empty at the moment she pastes.